A technical writer has attached a very long API manual, about 15,000 words, to the skill she is building for a Claude Code plugin. She wonders whether a file of that size calls for anything extra in her main instructions.

The skill-development skill in Anthropic's plugin-dev toolkit gives a best practice for this case. When files in a skill's `references/` directory, the place for documentation that is loaded into context as needed, are large, the skill's `SKILL.md` should include grep search patterns. Large here means more than 10k words.

Her manual is over that threshold. She would keep it under `references/`, for instance as `references/api_docs.md`, and write grep search patterns for it into `SKILL.md`, the required file that carries the skill's instructions. The recommendation is tied to size, so it does not cover her shorter reference files.